**Team messaging with Anthropic's product-management plugin: Slack, Teams, or both?**

Slack is the one that comes included. The product-management plugin in anthropics/knowledge-work-plugins groups messaging tools under its chat category, which its files refer to with the placeholder `~~chat`, meaning whichever chat tool you have connected. The plugin includes a Slack MCP server for that category. Microsoft Teams is listed too, as another option and not as an included server. Because the plugin's CONNECTORS.md says that any MCP server in a category works, a Teams server can fill `~~chat` for a company that uses Microsoft Teams.